**Exercises with answers: rulings in a Claude latency search**

Each exercise concerns a measured search over Claude API configurations (model, effort level and thinking setting) on an eval. Noise is the gap between two side-by-side runs of the current setup. The figures are illustrative.

**1.** The cost limit is $0.10 per task and cost noise is $0.01. Configuration P measures $0.105 and Q measures $0.14. Which gets a full pass?

*P does, provided it is not a clear loser on other grounds. Q exceeds the limit by more than the noise, so it is marked "above your cost limit" and gets none.*

**2.** After the full eval, R is best within the limit, S is best at no more than today's cost, and T is tied with S. What goes forward?

*All three. Anything tied with either leader is carried along.*

**3.** Fast mode on the current model breaks the limit, but a smaller model might offset the cost. Is it tested?

*Yes, as a fourth axis, since the pairing could hold total cost per task within the limit. It would also enter if the limit admitted it or the user asked what it buys. With no promising pairing, it is listed as not tried, priced from the Fast Mode documentation.*

**4.** The project runs a current-generation model. Do larger models enter? Older ones?

*Larger current-generation models that the account can call do, as do smaller ones. Older models enter only on the user's request or when the project runs one now.*

**5.** Funds are tight. May the final re-run's reserve pay for more combinations?

*No. The reserve covers one fresh full pass and two rounds of removing each kept change once, and the plan is cut first.*